"Start the new tunnel client" is step 3 of the no-gap Docker Compose change for a Claude Enterprise MCP tunnel. By this point the second Compose project's proxy is running, and the shell variable `NEW` holds that project's name. In the same shell, run:

```bash
docker compose -p "${NEW:?}" up -d && sleep 5 && docker compose -p "$NEW" logs tunnel-client
```

The printed log has to pass two checks before you continue: it shows `relay authenticated`, and it contains no `at capacity` line.